A TRES Finance report stuck at `IN_PROGRESS` indefinitely points to a missing data prerequisite, for example no commit snapshot; Claude is to explain the gap to the user and propose a different report. A 200 trigger followed by `status: ERROR` ("must select exactly one …" or "required …") points instead to a missing required filter. There Claude locates the argument name via `introspect`, pulls valid values from a list query like `assetClass` or `internalAccount`, supplies exactly what is needed and triggers again. Both diagnoses come from the tres-report-create skill of the TRES Finance plugin for Claude Code.